**An agent loop that continues unfinished turns**

A loop that drives Claude through lengthy sandbox work, such as cleaning data and then charting it, has to recognize a response that stopped before the turn was done. It should return that response unmodified in the next request so Claude picks up again, and it should attach the paused response's container ID. Otherwise a new container is used and the cleaned data files from the first part of the turn are gone. The Claude API marks this case for the code execution tool with the stop reason `pause_turn`.